**My supplier sends new prices in a spreadsheet. I heard the Horoshop plugin by MakeBox can take that, or even a table pasted into chat, and won't update anything until I say so. True?**

Yes, that matches its description. The `import-price-list` skill in Store Manager for Horoshop by MakeBox compares a supplier price list, a spreadsheet or a pasted table with your Horoshop (Хорошоп) catalog. It then updates prices, stock and new products after approval, so the update depends on your consent. One request that the plugin's Claude marketplace listing gives for this skill is "update prices from this file".